In a budget meeting about a crossword-hint app, a product manager scrolls through logs, sees that each reasoning note is a sentence long, and concludes that reasoning is nearly free. The app calls `claude-opus-5-6` through the Claude API's Python SDK with `thinking={"type": "adaptive", "display": "summarized"}`.

Those notes cannot support the conclusion either way. With `display` set to `"summarized"`, thinking blocks carry summary text, and the summaries don't show what the thinking cost. The figures to bring to the meeting are the token counts in each response's `usage` object:

```python
print(response.usage.output_tokens)
if details := response.usage.output_tokens_details:
    print(details.thinking_tokens)
```

`output_tokens` is the output total, and `thinking_tokens` is the part of it spent on thinking. When a hint needs tool calls and therefore several requests, the counts are summed across all the requests in that turn.